A software engineer who teaches an evening meetup wants a hands-on project showing AI agents doing real financial research on public company reports, with a browser interface her students can run themselves.

The Research Desk fits that goal. It is an SEC agents workshop in Anthropic's GitHub repository anthropics/cwc-workshops, built on Claude Managed Agents. Participants build an equity research desk that reads filings made to the U.S. Securities and Exchange Commission with `edgartools`, a Python package for SEC data, and the desk runs behind a self-hosted web console. The guided walkthrough is the workshop's WORKSHOP.md file.

She should set expectations before class. The Research Desk is workshop sample code: it is not maintained and it does not accept contributions, so fixes her students make cannot be contributed back to the workshop.